**Q: Snowflake's results with Yoodli?**

Anthropic's case study on Yoodli reports two numbers for Snowflake, a customer of the Claude-based AI roleplay platform. First, Snowflake recovered more than 1,600 manager hours per quarter. Managers had previously spent that time running manual, repetitive roleplay sessions, which Snowflake replaced with Yoodli's AI-driven practice. Second, participation reached 94% across more than 3,000 sales reps. Note that the hours figure is quarterly and refers specifically to manager time, while the participation rate describes the sales reps who took part in practice.